**So I don't have to restart Claude Code after adding or editing a hookify rule?**

Correct. Rules in the hookify plugin need no restart. A new rule, or a change to an existing one, takes effect immediately on the next tool use, because the hookify hooks are already loaded and read the rule files at that point. The `/hookify` command file advises testing rules immediately after creating them. The plugin's README gives an example for a rule that warns about `rm -rf`: ask Claude to run a command that should trigger it.

```
Run rm -rf /tmp/test
```

According to the README, the warning message should appear immediately.